To check whether a bug lines up with a specific change, the `/debug` skill in Anthropic's Engineering plugin directs Claude to find the recent commits and pull requests (PRs) that touched the affected code paths. This instruction applies if a source control tool is connected. In the skill's file in the knowledge-work-plugins GitHub repository, that tool is written as the placeholder `~~source control`.